Claude Code artifacts, the live web pages built from a session's work, had debugging as one of their most common use cases in Anthropic's internal testing, the company reported on June 18, 2026. In its typical example, an engineer starts an incident investigation before standup. Claude Code works through the logs and publishes a timeline, the suspect commits and an error-rate chart. It has republished the page twice by the time standup begins, so team members and stakeholders look at the same view with the same context.